A coloring page for every name on a list, letters to cut out for a wall, a sign in color and lettering in graffiti style are four different results that one Claude plugin can produce. Each begins with text such as a name, several names, a few words or the alphabet. The marketplace listing that describes these four options belongs to Bubble Letter Generator.